Holding Claude API credentials, or credentials for a cloud platform that offers the product, satisfies the first requirement for using Claude Managed Agents. The second is per request: every call to one of its endpoints carries a beta header, the mechanism that gives access to features before they join the standard API. For this beta the value is `managed-agents-2026-04-01`. Cloud and self-hosted sandboxes add a third condition, an organization where HIPAA readiness is off.